**I'm new to this. When Anthropic's small-business plugin puts a person into Salesforce for me, how does it decide which company they work for?**

It goes by the domain of their email address. Salesforce stores a contact's company in the `AccountId` field, which points to an Account record. The plugin's `crm-autopilot` skill tells Claude to compare the contact's email domain with your existing Accounts and act on the number of matches.

With exactly one matching Account, Claude is to propose that Account as the company. With no match, or with several, it is to leave `AccountId` blank and tell you that it did so. Two Accounts sharing the same domain, for example, means a blank field and a note to you.